**What to do about Claude Tag's capacity message**

"Still waiting for available capacity" is the notice that Claude Tag, Claude's Slack app, posts when a session is queued. The right response is to wait a few minutes. If you have more context to give, @-mention Claude in that same thread. Avoid opening a new thread, which only queues a second session behind the first. When several more minutes pass and Claude still hasn't started, take the problem to your Claude admin, meaning the person who manages your organization's Claude account at claude.ai.